Claude Managed Agents carries beta status on each platform that offers it: the Claude API, Amazon Bedrock, Claude Platform on AWS, and Claude Models on Google Cloud (Anthropic managed). It is not eligible for zero data retention (ZDR). The single exception is self-hosted Managed Agents under Legacy ZDR. The reason lies in how sessions work: they are stateful resources, and their transcripts persist until you delete them.